**Q: I learn best from tiny programs. What's a small Python test to watch Claude Opus 5.6 call an addition tool while streaming?**

Ask it an arithmetic question through the Python SDK's tool runner (beta), the helper that runs your tools whenever Claude requests them. Define `calculate_sum` first with the `@beta_tool` decorator, type hints and a docstring, then run this:

```python
client = anthropic.Anthropic()
# ... define calculate_sum here
runner = client.beta.messages.tool_runner(
    model="claude-opus-5-6",
    max_tokens=1024,
    tools=[calculate_sum],
    messages=[{"role": "user", "content": "What is 15 + 27?"}],
    stream=True,
)

for message_stream in runner:
    for event in message_stream:
        print("event:", event)
    print("message:", message_stream.get_final_message())

print(runner.until_done())
```

`stream=True` makes each pass of the outer loop a `BetaMessageStream` for one turn. The inner loop prints that turn's events, the next line prints the turn's accumulated message, and once the outer loop ends the program prints the result of `runner.until_done()`.